**Q: Is it true that a Zoom account-level OAuth app can pick between `me` and a real user ID?**

That's true. According to the Zoom Plugin's API Architecture reference, an account-level OAuth app can use either the `me` keyword or a `userId` in Zoom REST API paths. When such an app sends `me`, as in `GET /v2/users/me`, the keyword resolves to the user who installed the app.

The other two app types have no such choice. A user-level OAuth app must use `me`, which there resolves to the authenticated user, and a Server-to-Server OAuth app must not use `me` and has to supply an actual `userId` or email address.